**Briefing: balance movements, prices and wallets in TRES report analysis**

The `tres-report-analyzer` skill belongs to the TRES Finance plugin for Claude Code. Its analysis playbook sets out what Claude should report for each TRES export. This briefing covers three of them.

**Balance Trends (`BALANCE_TRENDS`).** The checklist inherits everything from the Asset Balances analysis and adds five items about change. Claude ranks the top 5 positive movers by Amount Change (T) or Fiat Value Change ($) and the top 5 by decline. It notes assets that fell from a positive balance to zero, meaning fully withdrawn or sold, and new assets where previous = 0 and current > 0. For price impact, it compares Previous Fiat Value with the current value and separates the change in price from the change in quantity.

**Asset Fiat Values (`DAILY_ASSET_PRICING`).** Here Claude gives the date the export covers and the number of unique assets with pricing. Assets whose Price Source is "manual" have manually overridden prices and are listed. The largest swings within the 24-hour period are found by setting the maximum against the minimum for the same asset, and gaps in the hourly data are reported as missing hours. Prices are also compared between platforms, because one asset should be priced similarly on each.

**Organization Wallets (`INTERNAL_ACCOUNTS`).** The playbook asks for the wallet count with a breakdown by type, the total fiat value, the split between active and inactive wallets, and the number of wallets on each chain. Wallets with a zero balance or no name are called out, as are recently added ones, identified by Added Date.